**Headers of the Get Agent endpoint**

Get Agent (`GET /v1/agents/{agent_id}`), the beta Managed Agents endpoint of the Claude API, lists three headers, each marked optional. `anthropic-version` is a string. `anthropic-beta` is an array of AnthropicBeta values. `anthropic-workspace-id` is a string. The first two appear in the example curl request like this:

```bash
-H 'anthropic-version: 2026-10-21' \
-H 'anthropic-beta: managed-agents-2026-04-01'
```